Session state for the bash tool in the Claude API lives on the client side. The state in question is what a shell remembers, such as the working directory and environment variables. Keeping the shell session alive from one turn of the conversation to the next is the job of the developer's application, which holds a single bash process open across tool calls. Claude only requests commands through `tool_use` blocks and reads the output that the application returns.